**Decision guide: which prompting fix matches which kind of inconsistency in Claude**

Inconsistent output from an application on the Claude API can take different forms, and each has its own prompting remedy. Start by naming what varies from one response to the next.

*The task is complex and the results are uneven.* Suppose one prompt asks Claude to read a customer interview, extract the complaints, rank them and draft a memo. The technique for this case is prompt chaining, which means dividing a complex task into smaller, consistent subtasks and giving each subtask a prompt of its own. Extraction, ranking and drafting become three prompts. With a single subtask per prompt, inconsistency errors go down across scaled workflows, such as one that processes every interview a company records.

*The persona is unstable.* A role-based application is one in which Claude plays a defined character, such as a branded assistant or a tutor. Holding that character steady takes deliberate prompting, and two techniques do the work. The first is to establish the role in a system prompt. The second is to prepare Claude for the scenarios it may face.

*The persona holds until a particular situation comes up.* Here the second technique is the one to apply. Write out the common scenarios in the prompt and put the expected response next to each. The list "trains" Claude to deal with diverse situations without breaking character, and that training happens entirely through the text of the prompt.

*The shape of the JSON varies.* For JSON that follows a schema, use the structured outputs feature instead of prompting techniques, unless you need more flexibility than a schema allows.

Chaining changes how many prompts you send and what each covers. The character techniques change what a prompt says about who Claude is and how it reacts.